A developer has built a market-research agent on Managed Agents and wants analysts to see that a long job is still moving. A colleague's Messages API app shows a short note before tool calls, so he searches the agent's configuration for the same switch and finds nothing.

The colleague is using progress updates, notes that Claude writes between tool calls. Their display setting is a Messages API beta on select models such as Claude Opus 5.5: `thinking.display` set to `"updates"`, plus the `thinking-display-updates-2026-08-18` beta. Managed Agents does not offer it. The setting lives inside the `thinking` field, and an agent has no such field to hold it.

With Managed Agents, the way to follow an agent's progress is session events, so his progress view should be built on those. The `"updates"` setting is an option only for apps that call the Messages API.